**Q: We deploy Claude Code plugins across our company. One has a broken display field in `plugin.json`, so Claude Code has always refused it and we never removed it. It's still harmless, right?**

That assumption is out of date. Claude Code 2.1.326 (November 16, 2026) changed how it treats enabled plugins that had been refused for a malformed display field in `plugin.json`. From that release they loaded, and their hooks and MCP servers loaded with them. If your plugin is enabled, expect it to be active on that version. The release note told administrators to check the plugins they deploy, so review your list for any that stayed inactive only because of this refusal. Run `claude --version` on a machine to see which version it has.